# Your first hour as an Owner responsible for MCP tunnels

MCP tunnels in Claude Enterprise are administered in claude.ai under **Organization settings > Tunnels**. This walkthrough shows a new Owner (Owner or Primary Owner) what to look at on arrival.

**1. Confirm that the page opens.** It may be absent, or its link may land on a different settings page. Check two things: that you are an Owner in an organization on the Enterprise plan, and that no compliance configuration rules out tunnels. With both confirmed, ask your Anthropic account team for access to MCP tunnels.

**2. See which actions are offered.** A page that lets you only archive and revoke is behaving as expected for an organization that has lost the use of tunnels.

**3. Open each tunnel.** One that lacks a **Connect tokens** section comes from the research preview. Follow "Upgrading from research preview" for it.

**4. Find out whether tokens can be created.** Connect tokens and setup tokens are governed by the setting that allows new API keys. When it is off, you see **Creating tunnel tokens is turned off for this organization**. Tokens already issued stay valid until they expire, so ask the account team how to allow new API keys ahead of a connect token's expiry.

**5. Count the tunnels.** **Limit of 10 tunnels reached** and **This organization already has the maximum number of tunnels it may create** share a remedy. Either ask the account team about the limit or remove a tunnel that you don't use. Removal archives the tunnel permanently, so do it together with whoever runs that tunnel's stack.